**Which permission mode a Claude Code subagent uses**

By default, a subagent takes its permission mode from the session that launched it, according to the Claude Code 2.1.212 release note of July 17, 2026. That inheritance accompanied a deprecation in the same version: a value passed to the Task tool for this purpose was no longer honored. The deprecated and ignored parameter was `mode`.